**Q: How long should the JWT that my back end sends to `auth.claude.com` live? I'm picking an expiry.**

Pick a short one. That JWT is a client assertion: your identity provider issues it to your back end, and the back end sends it to prove that a request to `auth.claude.com` comes from your app. It's one of the two ways a confidential client authenticates for signing in with Claude, which is in beta.

The ceiling is your issuer's maximum lifetime, 1 hour by default, and the assertion's lifetime must stay within it. The reason to go short is interception: anyone who captures a client assertion can use it until it expires, so a briefer lifetime leaves a smaller window for misuse.